# Claude in Chrome: where it runs and how permissions are set

Claude in Chrome is offered on paid plans: Pro, Max, Ultra, Team, and Enterprise. It can be used from three places, which are the Chrome side panel, Claude Cowork, and Claude Code.

## Two versions of the side panel

The side panel runs as a Claude Cowork session, and this version is called the Cowork side panel. Enterprise plans add a condition: an owner has to enable both Claude in Chrome and Cowork in the cloud. Until the owner has done so, the side panel on that Enterprise plan uses the classic experience. The distinction matters because some permission behavior depends on which side panel is in use.

## Permission modes

A permission mode controls what Claude can access and do. There are three, each with a short name:

| Mode | Short name |
|---|---|
| Manually approve | Manual |
| Automatically approve | Auto |
| Skip all approvals | Skip |

The mode is selected from a drop-down menu on the chat input. That menu appears in the extension side panel and in Claude Desktop.

## The starting mode

In the Cowork side panel, the default is "Automatically approve." A person who has never changed the drop-down there is working in Auto. The choice also persists: someone who switches the Cowork side panel to "Manually approve" will find that mode still selected in later sessions, because the side panel keeps a changed mode for future sessions.